**Removing a project document**

An engineer who maintains his company's internal admin console can already display documents from Claude projects, and he now asks which request should sit behind a remove button. In the Claude Compliance API the answer is "Delete project document", which deletes a project document for compliance purposes:

```
DELETE /v1/compliance/apps/projects/documents/{document_id}
```

He substitutes the ID of the document to be removed for `{document_id}`. The path is the same one that returns a document's content when it is called with `GET`, so his code must set the method to `DELETE` for the removal to happen. The response to a deletion is a `DocumentDeleteResponse` object, whose `type` is the constant `"claude_project_document_deleted"` and whose `claude_project_document_id` names the document that was deleted.